Above-level students add a counter-argument and rebuttal to their claim-evidence-reasoning (CER) response, at-level students get only the prompt, and below-level students get a sentence support, while the CER structure itself is shared. For the class consensus model that everyone helps build and revise, the tiers receive a partial template (Below), a blank model (At) or the task of extending it to another case (Above). Every tier also uses and adds to the driving question board. Anthropic's `k12-lesson-differentiation` skill makes these three elements mandatory in science lessons when OpenSciEd use is confirmed.